**Q: I assumed Claude Code's automatic model switch after a flagged message couldn't touch our custom deployment, because Claude Code doesn't know its name. True?**

That assumption is out of date. Claude Code can switch models automatically after a message is flagged, and version 2.1.312, dated October 27, 2026, widened this to include model names that Claude Code doesn't recognize. Custom deployment names were the stated example, so a session on your deployment is covered from that release on. If you don't want these switches, an environment variable disables them:

```bash
export CLAUDE_CODE_DISABLE_REFUSAL_FALLBACK=1
```

Setting `CLAUDE_CODE_DISABLE_REFUSAL_FALLBACK` to `1` turns off the automatic model switches that follow a flagged message.